**Lifetime of a `$.clock.every` timer in a Claude Code mod**

A `$.clock.every` timer that a Claude Code mod starts in its `session.start` hook belongs to that instance of the mod's JavaScript module. The timer stops after the module reloads, which happens, for example, when you edit the module during development. The new instance of the module then starts its own timer.

```javascript
on('session.start', async ($, e, next) => {
  $.clock.every(1000, () => $.ui.invalidate('ui.render'))
  return next(e)
})
```

For this code, the old one-second redraw timer ends with the reload and a fresh one takes over.